# A conversation about edits made outside Terraform in Claude Tag

Two engineers at a Claude Enterprise organization manage Slack channels through the Anthropic Terraform provider and the beta Claude Tag API.

**Priya:** The sales lead rewrites her channel's instructions in claude.ai, and our pipeline keeps undoing them.

**Marco:** That's expected. The next apply reverts changes made in claude.ai or Slack to `enabled`, `instructions`, `model`, `environment_id` and `guest_policy`. If we declare the setting, our value comes back. If we omit it, it gets cleared.

**Priya:** I want her edits to survive.

**Marco:** Then list that setting in the resource's `lifecycle` block:

```hcl
lifecycle {
  ignore_changes = [settings.instructions]
}
```

One limit: it has no effect on a resource's first apply, which still clears a setting that we leave out.

**Priya:** And if we wanted people to stop editing instead?

**Marco:** An organization owner can turn on Claude Tag read-only mode. That stops most of those changes, not all, and the provider isn't blocked by it.

**Priya:** Someone also set the channel's reply mode by hand, and it survived. Why?

**Marco:** Our configuration omits `reply_mode`, and an omitted reply mode keeps its value. It isn't one of the five.

**Priya:** Is anything else in that channel at risk?

**Marco:** An admin set `guest_policy` to `restrict` this morning, and our `settings` doesn't include it. The next apply would clear it, and Claude could then answer while a Slack guest is in the channel. We should declare it or add it to `ignore_changes` before the pipeline runs.